**A database helper meant to read and never change data**

Lena, a data analyst at a bike rental company, wants Claude Code to answer questions such as "how many rides started downtown last month" from the command line. She worries that a stray statement could overwrite a table.

She can define a Claude Code subagent, a specialized assistant with its own tool access, and attach a `PreToolUse` hook, which checks a tool call before it executes:

```yaml
---
name: db-reader
description: Execute read-only database queries
tools: Bash
hooks:
  PreToolUse:
    - matcher: "Bash"
      hooks:
        - type: command
          command: "./scripts/validate-readonly-query.sh"
---
```

The script named in `command` runs before each Bash tool call and blocks commands containing common SQL write keywords such as `INSERT`, `UPDATE` and `DROP`. Other writes get through the hook, so Lena should also connect with a read-only database user. On macOS and Linux the script must be executable.